The SDK Upgrade Workflow (Changelog + RSS) is a reference file in the partner-built Zoom plugin, a Claude plugin for planning, building and debugging Zoom integrations. It sits at `skills/general/references/sdk-upgrade-workflow.md` inside the plugin's directory, `partner-built/zoom-plugin`, in the anthropics/knowledge-work-plugins GitHub repository. The file describes a reusable process for upgrading Zoom SDK integrations from an older customer version to the latest one with low regression risk.